**Stopping Windows security tools from interfering with Claude Code transcripts**

Two changes can keep scanning, encryption or endpoint-management software on Windows from interfering with Claude Code's transcript reads. The first choice is an exclusion for the folder holding session transcripts, which is `%USERPROFILE%\.claude\projects` unless `CLAUDE_CONFIG_DIR` points to another directory. The fallback, for when exclusions aren't possible, is adding Claude Code to the tool's allowed applications. Try the resume again after either change. These steps answer the error `Windows reported an error (EBADF) when Claude Code read this session's transcript file`.